**"We'll fix it when it breaks," says a moving company's lead**

Quotes at a moving company are prepared by an agent on Claude Managed Agents (beta). A script in its `limited` cloud sandbox creates a follow-up session through the Claude API, using the session's organization's key. The call has never failed, so the tech lead files the migration under "someday".

Creating a session is one of the listed restricted calls, and its clean record only reflects timing. Before December 14, 2026, only errors marked "already fails" apply. The others reach sandboxes in stages from that date, so a success today says nothing about a later run. Once the error reaches this sandbox, the call returns 400.

The team should move the session creation out of the sandbox while it still works, and do the same for every other listed call.